Commands that Claude Code runs can be sandboxed while a build keeps what it needs. Say the build writes to `/tmp/build` and reaches `registry.npmjs.org` plus hosts matching `*.example.com`. The directory is made writable and the domains are allowed in advance through one object in the settings file, named `sandbox`, which a team can commit in `.claude/settings.json`:

```json
{
  "sandbox": {
    "enabled": true,
    "filesystem": {
      "allowWrite": ["/tmp/build"]
    },
    "network": {
      "allowedDomains": ["registry.npmjs.org", "*.example.com"]
    }
  }
}
```